A platform lead at a retailer wants Claude's automatic safety review to know which internal systems the company trusts. Her developers work in Claude Desktop on 3P, some locally and some on a build server over SSH, and her analysts run tasks.

The `autoModeRules` key does this. In Auto mode, a safety classifier reviews Claude's actions and blocks those it judges risky, and `autoModeRules` tells it what the organization trusts and adds block and allow rules. The key takes the value of Claude Code's `autoMode` settings. It applies to tasks and to Code sessions, including those on an SSH host, so it covers all three of her groups.

One case is left out: a `claude` command that runs in a terminal or in a session's shell doesn't get `autoModeRules`. For that, she deploys Claude Code's `autoMode` settings in Claude Code managed settings on each device.